**Deciding whether users can install Claude artifacts as apps**

An admin on a Team or Enterprise plan who wants to allow or block installing Claude artifacts as apps, and to limit what those apps can ask for, has three switches to work with. They are named Install as app, App permissions, and Full access to the computer, and they sit under Organization settings > Artifacts. Allow up to about an hour after flipping one. Because app installation is a beta, an organization it hasn't reached yet won't see the switches at all.